**Which model stopped the action?**

Ahmed, an operations analyst, sees Claude report in a Slack thread that a permission check blocked an action. Nobody on his team clicked anything, and he knows they chose a model other than Claude Sonnet 5 for their work. He wants to understand what made the decision.

Claude Tag channel sessions and routines, its scheduled tasks, run in auto mode. In auto mode, Claude's permission checker reviews each action and can stop it. The checker runs on Claude Sonnet 5, even when the sessions and routines themselves run on a different model.

So the model his team picked isn't the one reviewing actions. If the blocked action used to run, Ahmed should ask whether Claude Sonnet 5 is still on. On the Enterprise plan an admin can turn a model off organization-wide, and while Claude Sonnet 5 is off, the checker blocks actions it would otherwise allow.